**I have a pile of metrics and need to explain them to people who won't sit and read charts. Can Claude Data turn numbers into something more like a narrative?**

Yes. Claude Data, the product Anthropic previously called Claude Dashboards, goes beyond dashboards, and Claude can help draft two narrative formats from your metrics: data stories and narrated videos. What Claude helps produce is a draft, and it is meant for you to review before you share it with anyone. Data stories were among the features added when Claude Data became generally available.